Silver has become more expensive for a jeweller who sells on Etsy. He wants every ring to cost a bit more, and he wants all his stud earrings at one identical price.

Both changes fit `bulk-edit-prices`, a skill in the Bulk Edit Listings for Etsy plugin for Claude. The skill changes prices on many Etsy listings at once in one of two ways: by percentage, or to one fixed price. A percentage rise suits the rings, and a fixed price suits the studs. It is meant for a seller who wants to raise, lower or set prices for several listings. The skill provides a before and after table and an approval step, so the jeweller can compare old and new prices before he agrees.